The bioRxiv Connector is a listing in the Claude marketplace on claude.com, where it appears under the name "bioRxiv". It gives Claude access to data from two preprint servers, bioRxiv and medRxiv. A preprint is a research paper posted before peer review. Although the listing carries only the bioRxiv name, its stated scope covers both servers, and its one-line summary reads "Access bioRxiv and medRxiv preprint data".